Anyone checking which IP addresses and address ranges are permitted to access an organization can find them in the Compliance API's effective organization settings response, served at `GET /v1/compliance/organizations/{organization_id}/settings`. When the admin setting "IP allowlist" is turned off, the response shows an empty array there. The setting that carries this array of strings is `ip_allowlist_ip_ranges`.